**Which checks belong in the Anthropic TypeScript SDK client**

Whether a check belongs on the client side of `@anthropic-ai/sdk` depends on whether the Claude API already performs it. A path that falls outside the working directory is never seen by the API, and for that reason the client checks it. Comparing the model's tool input with the tool's schema a second time is something the repository's CLAUDE.md tells contributors not to do. A configurable cap is also named alongside these rules: `AgentToolContext.maxFileBytes`.